**`prompt_too_long` from the advisor, but I never send it a prompt**

*Huh? My long-running agent got this on a Claude advisor tool call. Elsewhere in the logs I also found `model_not_found` and `unavailable`. What are these?*

With the advisor tool (beta, header `advisor-tool-2026-03-01`), the server builds the advisor model's view from the conversation transcript. `prompt_too_long` means that transcript exceeded the advisor model's context window.

`model_not_found` tells you the advisor model configured in the tool definition's `model` field is not available. `unavailable` is the catch-all for any other advisor failure that has no more specific code.

Each one is an `error_code` inside an `advisor_tool_result_error`. The executor, the model carrying out your task, receives the error and goes on without further advice, and the Messages API request itself does not fail.